Adaptive thinking, set with `thinking={"type": "adaptive"}`, can be included in a Claude API cache pre-warm, the `max_tokens: 0` call that writes the prompt cache ahead of real traffic. Send it with the same `effort` value that real requests use. The Python SDK call below fits traffic that runs adaptive thinking at high effort on `claude-opus-5-6`. These values are examples, so substitute whatever your real requests send.

```python
client.messages.create(
    model="claude-opus-5-6",
    max_tokens=0,
    thinking={"type": "adaptive"},
    output_config={"effort": "high"},
    system=[{
        "type": "text",
        "text": SYSTEM_PROMPT,
        "cache_control": {"type": "ephemeral"},
    }],
    messages=[{"role": "user", "content": "warmup"}],
)
```